# Compatibility Sheet: Memory Stores in Self-Hosted Sandboxes

**Product.** Claude Managed Agents lets sessions on a self-hosted environment attach memory stores. Your own worker process downloads each store into the sandbox and uploads what the agent changes, a task that Anthropic's infrastructure handles for cloud environments.

**Release status.** The feature is in beta on the Claude API, under the beta header `managed-agents-2026-04-01`.

**Data retention.** It is not eligible for zero data retention (ZDR). The one exception is self-hosted Managed Agents under Legacy ZDR. A session is a stateful resource, and its transcript persists until you delete it.

**Workers.** Choose either the `ant` CLI, version 1.33.0 or later, or `EnvironmentWorker` in the Python, TypeScript, or Go SDK.

**Host conditions.** Besides a memory-capable worker, you need a POSIX filesystem (Windows is not supported) and a `/mnt/memory` directory that the worker can write to. When your own code starts the worker, it also has to hand over the work item's secret.

**Models, grouped by family.**

| Family | Supported model IDs |
|---|---|
| Fable | `claude-fable-5-2`, `claude-fable-5-1`, `claude-fable-5` |
| Mythos | `claude-mythos-5-2`, `claude-mythos-5-1`, `claude-mythos-5`, `claude-mythos-preview` |
| Opus | `claude-opus-5-6`, `claude-opus-5-5`, `claude-opus-5`, `claude-opus-4-8`, `claude-opus-4-7`, `claude-opus-4-6`, `claude-opus-4-5-20251101` |
| Sonnet | `claude-sonnet-5-6`, `claude-sonnet-5-5`, `claude-sonnet-5`, `claude-sonnet-4-6` |
| Haiku | `claude-haiku-5-5`, `claude-haiku-4-5-20251001` |

Two of the twenty IDs carry a date suffix, `claude-opus-4-5-20251101` and `claude-haiku-4-5-20251001`, and that suffix is part of the listed name.